Amazon Bedrock is alone among cloud platforms in having different effort model lists for its two APIs: 11 models for the Messages API and 17 for Managed Agents. Effort is the parameter that controls how many tokens Claude uses per response. Claude Platform on AWS lists the same 15 models under both APIs, and Claude Models on Google Cloud (Anthropic managed) lists the same 18 under both.